**The Zoom Video SDK WinForms architecture: what each layer handles**

The Zoom Video SDK WinForms architecture, as laid out in the Zoom plugin's UI Integration Guide, gives each of its three layers its own kind of data. The native C++ SDK delivers callbacks and video frames of type `YUVRawDataI420`. In the middle, the C++/CLI wrapper relies on `gcroot<T^>`, which lets native code hold a reference to a managed object, and it converts frames from YUV to RGB. The C# WinForms layer works with events and `Bitmap^` objects.